Priority Tier overflow on the Claude API goes to the standard tier. If an organization with an existing commitment sends more traffic than its committed capacity allows, the extra requests fall back automatically and receive standard tier's best-effort availability. One separate limit still applies: requests assigned Priority Tier also draw on the regular rate limits, and a request that would exceed those limits is declined. Priority Tier is legacy, and its commitments are no longer sold.